**Finance is asking about our Claude Enterprise costs. Does changing the default model really matter when people can switch anyway?**

It does, and spend is one of the two main reasons to change the default or restrict models in Claude Enterprise. Models use tokens differently, so they cost different amounts to run, and the most capable model is usually the most expensive place for routine work. Most members run whichever model they see when they start a new task, so the default steers most of your organization's spend even though switching is allowed. A model restriction, which limits the models a group can reach, does a different job: it caps what that group can spend per interaction.